**Can any Claude organization pull its chats through the Compliance API?**

*We use claude.ai at work. Can we export chats and uploads programmatically, and would that include our Claude Code sessions?*

That depends on your organization type. The Compliance API endpoints for chats, files, and projects are open only to Claude Enterprise organizations. With them, compliance reviewers can retrieve and delete claude.ai chats, file uploads, projects, and project attachments. The supported uses are eDiscovery (electronic discovery) exports, data loss prevention (DLP) enforcement, and responses to account deletion.

Claude Code sessions are a separate matter. Transcripts of sessions in apps such as Cowork and Claude Code are handled under session transcript retrieval, apart from the chat, file, and project endpoints.